**Tightest possible setup for a Notion key?**

*Need a copy-paste example. Claude Managed Agents, Notion key, usable against Notion's API alone and in request headers alone.*

Store it in a vault (the Managed Agents credential store) as an environment-variable credential with this `auth` block:

```json
"auth": {
  "type": "environment_variable",
  "secret_name": "NOTION_API_KEY",
  "secret_value": "ntn_your-secret-here",
  "networking": {
    "type": "limited",
    "allowed_hosts": ["api.notion.com"]
  },
  "injection_location": { "header": true, "body": false }
}
```

The `networking` part restricts substitution of the secret to requests bound for `api.notion.com`, and `injection_location` restricts it to headers. The session's environment must also be able to reach that domain, through `unrestricted` networking or its own `allowed_hosts`. This credential type needs Anthropic-managed egress, so it isn't available with self-hosted sandboxes.